A scientist who has to choose a research problem, come up with a project idea, get a stuck project moving again or make a strategic scientific decision has a dedicated skill in Anthropic's bio-research plugin. That skill is called scientific-problem-selection. Its definition is kept at `bio-research/skills/scientific-problem-selection/SKILL.md` in the anthropics/knowledge-work-plugins repository on GitHub.